**Q: I've been asked to write down our brand voice for the first time and have no idea what belongs in it. Does the Marketing plugin offer an outline?**

The `brand-review` skill in Anthropic's Marketing plugin includes a Brand Voice Documentation Framework, used either to evaluate content or to help a user document a brand voice. It says a complete brand voice document covers seven areas:

1. Brand Personality, which defines the brand as if it were a person.
2. Voice Attributes.
3. Audience Awareness.
4. Core Messaging Pillars.
5. Tone Spectrum.
6. Style Rules, meaning specific grammar, formatting and language rules.
7. Terminology, meaning preferred and avoided terms.

For personality, the skill's example describes "a knowledgeable colleague who explains complex things simply, celebrates your wins genuinely, and never talks down to you."